**Disabling agent view for one Claude Code session**

*Can I kill agent view for a single run without editing config? And could the same trick re-enable it where settings have it off?*

Yes to the first, no to the second. The `CLAUDE_CODE_DISABLE_AGENT_VIEW` variable turns off agent view for one Claude Code session. Its settings-file counterpart is `disableAgentView`, which at `true` removes `claude agents`, `--bg`, `/background`, and the on-demand supervisor.

Neither control can reverse the other. When the setting has turned agent view off, the variable can't bring it back, and when the variable has turned it off for a session, `"disableAgentView": false` in a settings file won't restore it. Agent view is available only when neither one disables it.